**Is the Default Workspace a safe place for custom Claude Skills that only my team should touch? I haven't added anyone else to it.**

It isn't, because nobody has to be added to it. On Claude Platform, all service accounts can use the Default Workspace, and so can each user whose organization role permits API access. They get it on top of whichever workspaces you assign them to. Since custom Agent Skills (your uploaded instruction and script bundles) can be read, used and deleted by any API key with access to their workspace, Skills left in the Default Workspace are widely reachable inside your organization. Give Skills that must stay separate a workspace of their own, and reach them only through API keys scoped to that workspace.